**Order of entries in the Console's MCP server menu**

The **MCP server** dropdown, opened while you create a Claude Managed Agents session in the Claude Console, puts MCP tunnels at the top and the public connector catalog beneath them. MCP tunnels are Claude Platform's research preview for reaching private Model Context Protocol (MCP) servers. The menu shows those tunnels that belong to the session's workspace and have one or more active certificates.